`organization_media_urls_disabled` is the error code Claude returns when a request references a PDF by URL after an organization admin has turned off PDFs by URL in the Claude Console. The setting blocks URL sources in `document` blocks. To get the PDF to Claude anyway, send it as base64 data in the request or reference a Files API upload by its `file_id`.